`pause_turn` can arrive later in a batch than in a live call. This `stop_reason` value marks a turn that did not complete in Claude's server-side agentic loop, which runs server tools such as web fetch. In the Message Batches API there is no open connection to maintain, so the loop can run more iterations within a turn than a synchronous Messages API request before returning it. Batches are not exempt, however, and a batch result may still carry `stop_reason: "pause_turn"`.